**`model`, `max_tokens` and `betas` on a resuming call**

In the Python example for Resumable Messages (Claude API, beta), `model`, `max_tokens` and `betas` keep their first-request values. A resuming call repeats the original, and only fields that are allowed to change may differ. Below, `client` is the SDK client, `paused` is the paused response, `resumption` is its `stop_details.resumption`, and `messages` is the original list.

```python
if paused.content:
    messages.append({"role": "assistant", "content": paused.content})

with client.beta.messages.stream(
    model="claude-opus-5-6",
    max_tokens=32768,
    messages=messages,
    resumption={"type": "enabled", "token": resumption.token},
    betas=["resumption-2026-10-08"],
) as stream:
    resumed = stream.get_final_message()
```